Before a theater's box-office FAQ bot moves to Claude Models on Google Cloud (Anthropic managed), its developer sets aside an afternoon to write a function that translates model names for the new platform. The bot uses Claude Haiku 4.5 for quick questions and Claude Opus 4.7 for complicated ones.

The function would have nothing to do. Claude Models on Google Cloud (Anthropic managed) uses the Claude API's model ID format on both sides of the 4.6 generation line. A dated ID for an earlier model keeps its shape, and so does a dateless ID from the 4.6 generation or later:

```text
claude-haiku-4-5-20251001
claude-opus-4-7
```

The word in parentheses matters. Claude Models on Google Cloud (Google managed) is a separate offering, and for models before the 4.6 generation it separates the date with `@`, as in `claude-haiku-4-5@20251001`.